`subTransactionRollupRulePreview` is a TRES Finance GraphQL query that previews the impact of a rollup rule. It accepts `rule: RollupRuleInputType!`, `startDate: Date`, `endDate: Date` and `interval: Interval`. The tres-rollup-review skill in the TRES Finance plugin for Claude Code calls it like this:

```graphql
query RollupPreview($rule: RollupRuleInputType!, $startDate: Date, $endDate: Date, $interval: Interval) {
  subTransactionRollupRulePreview(rule: $rule, startDate: $startDate, endDate: $endDate, interval: $interval) {
    subTransactionCount
    transactionCount
  }
}
```

Two numbers come back: `subTransactionCount`, and `transactionCount`, which is the count of distinct parent transactions.